Under the clinical-trial-protocol skill in Anthropic's anthropics/healthcare repository, all concomitant medications, meaning those taken alongside the study intervention, are documented at each visit. The record holds the drug name, dose, route, frequency, indication, start date and stop date. Medication changes are documented in real time, and concomitant medications are recorded in the electronic case report form (eCRF). At each visit the investigator reviews the medications, assessing them for drug-drug interactions and for prohibited medications.